**I assumed I could pin the provider and model for our Claude Desktop users with environment variables in the `env` block of managed settings. Is that right?**

That approach doesn't work in Claude Desktop's local, SSH, WSL, and Cowork sessions. In those sessions, the `env` key in managed settings can't do three things: choose a provider, choose the session's model, or set `CLAUDE_CODE_DISABLE_FEATURE_FLAGS`.

For models, managed settings have separate keys. The `model` key sets a starting model ID for new local sessions, though users can still pick another model for a session. Model restrictions such as `availableModels` are enforced in Desktop's Claude Code sessions the same way as in the terminal CLI. The `env` block still has other uses, such as setting `CLAUDE_CODE_ENABLE_TELEMETRY` and the `OTEL_*` variables to export telemetry from Code tab sessions.